**Can we show our own bit of live information near where people type in Claude Desktop, generated by a script?**

Yes. Claude Desktop on 3P has an object key named `sessionStatusLine` ("Status line" in the app), available since 4.4212.0 and off unless set. Claude runs the program you name and shows the first line it prints above the message box.

The program runs on the user's device, as the signed-in user. Four kinds of event trigger it:

- A session opens.
- A turn ends, or its result arrives.
- The app regains focus.
- The model changes.

If a bootstrap server delivers the value, it may need the user's approval before it applies.